**What should I key my status line cache file on?**

Use `session_id`. Claude Code passes JSON session data to the status line script on stdin, and `session_id` is one of its fields. Two properties make it the right key: the value is stable for the lifetime of a session, so repeated runs of the script agree on one filename, and it is unique per session, so sessions running side by side get separate files.

After parsing the input, read it as `data['session_id']` in Python or `data.session_id` in Node.js. In Bash, extract it with `jq`:

```bash
input=$(cat)
SESSION_ID=$(echo "$input" | jq -r '.session_id')
```

Avoid process IDs for this purpose, because they change on each invocation.